The team behind an internal code-review bot scripts all of its workspace settings. Its workspace sends both Sealed Safety Data and copies of Transcripts and Safety Cases to one company Amazon S3 bucket, and the team wants a script to unhook both.

With Enterprise Frontier Safeguards (EFS, in beta), the Admin API detaches a customer-owned bucket when each storage field that names it is set to type `internal`. Two fields can name it, `inference_data_privacy.safeguards_storage` and `inference_data_privacy.transcripts_storage`, and one request can change both. This Python SDK call also enables Anthropic Human Review, because Anthropic might refuse a detach that leaves it off:

```python
client = anthropic.Anthropic()

workspace = client.beta.organization.workspaces.update(
    "wrkspc_01JwQvzr7rXLA5AGx3HKfFUJ",
    inference_data_privacy={
        "safeguards_storage": {"type": "internal"},
        "transcripts_storage": {"type": "internal"},
        "human_review": {"type": "enabled"},
    },
    betas=["efs-2026-10-01"],
)
```

The script repeats the call for every workspace that uses the bucket.